A developer of a math-proof checking tool hoped a move to newer Claude models would lower costs. She registered a minimum acceptable eval score in advance, then ran the strongest tier in her grid at every effort level. Each run fell short, and she is considering working through the smaller models next.

A fully failed top row is itself the result. In a model × effort cost search, the entry along the top tier doubles as a regime test. When the whole row misses the quality floor, the eval sits at or above the models' capability frontier. The search also presumes that lower tiers fail wherever a higher one does at the same effort. Upgrading here is a question of quality, so she should stop searching for savings and report that finding plainly.